**Three status labels on the advisor tool, and what each one means**

Features on Claude Platform carry labels for release stage and data handling. The advisor tool, which lets an executor model consult a higher-intelligence advisor model mid-generation, carries three that are worth reading separately: beta, eligible for zero data retention, and not HIPAA eligible.

**Beta.** A beta header is the mechanism that opens experimental features and new model capabilities to developers before those features join the standard API. The advisor tool is at that stage, and a Messages API request that uses it must include the header `advisor-tool-2026-03-01`.

**Zero data retention (ZDR): eligible, with restrictions.** The advisor tool qualifies for ZDR, but Covered Models are subject to restrictions. Covered Models, such as Claude Opus 5.6, require 30-day data retention unless an organization qualifies to use them with zero data retention. The requirement holds when the Covered Model is serving as the advisor, so the tool's eligibility doesn't settle the matter until the model is known.

**HIPAA: not eligible.** This label is independent of the previous one. Being ZDR eligible doesn't make the advisor tool HIPAA eligible, and its HIPAA status is simply "not eligible."

**Scope of the data handling labels.** The ZDR and HIPAA statuses are stated for one endpoint in one configuration: `/v1/messages` used with the `advisor` tool. A request falls under them when it goes to that endpoint and has an advisor tool (type `advisor_20260301`) among its `tools`.